**I'm new to Zoom development. Can my app join a Video SDK session with just the session name, or does it need some kind of credential?**

It needs a credential, specifically a JWT (JSON Web Token). The Session Join Pattern guide in the partner-built Zoom plugin, published in Anthropic's knowledge-work-plugins repository, flags this as critical: "You need a JWT token to join sessions. Generate from your SDK credentials."

Those credentials are two values, the SDK key and the SDK secret. In the guide's examples the key goes into the token's payload and the secret signs the token. The session name is still used, as one of the values inside the token. The guide gives a generator function in Python and another in Node.js, and both take the key, the secret and the session name.